Zero funding rounds is the result to expect from a company that has been acquired or is a subsidiary, even though its lookup succeeds. A call to `get_info_from_identifiers` resolves the name and reports status = "Operating Subsidiary". Since there are no rounds to retrieve, these companies should be left out of funding queries. The guidance appears in the notes of `sector-seeds.md`, part of the funding-digest skill in the S&P Global plugin.